A launchable spec is the end product when a user plans an A/B test with the following command:

```
/growthbook:experiment-design
```

Leading up to that handoff, the user is guided through framing a hypothesis, selecting metrics and estimating sample size. The Claude marketplace listing says the aim is a statistically rigorous test design, and it attributes this workflow to the dedicated experimentation skills of the GrowthBook Skills plugin.